**We're adding a tool to our Claude agent and expect maybe a 3-point gain on the eval. The pilot ran cleanly, so is it time for the full run?**

One comparison comes first. Take the noise floor from the pilot, meaning how much scores move when nothing about the app has changed, and write it next to the 3-point improvement you hope to detect.

Suppose the pilot's scores wander by about 6 points on their own. A 3-point gain would be hard to tell apart from that movement. If they wander by half a point, the gain has room to show. Put the two numbers side by side before paying for the full run, while the eval is still cheap to adjust.